The Postgres layout for the Claude Cookbook knowledge graph pipeline consists of three tables. `entities` holds the nodes, each with a name, type and summary. `relations` holds the edges, each linking a source to a target through a predicate. `aliases` ties name variants to an entity. This layout is one option for graphs that outgrow in-memory NetworkX storage, which is fine up to a few hundred thousand edges.

```
entities(id, name, type, summary)
relations(source_id, target_id, predicate)
aliases(entity_id, alias)
```